**Getting a task into Auto mode when its model lacks support**

A task in Claude Desktop on third-party (3P) with an LLM gateway can't always use Auto mode, for example when the selected model has no support for it. The remedy has two steps in order: choose a supporting model, then select **Auto**. When Claude Code can't run Auto mode for a task, the user sees `Couldn’t switch to Auto.` or `Auto isn’t available for this task. Switched to Manual.` The wording varies, as certain installs still display `Automatically approve` and `Manually approve` there.